The owner of a pet grooming chain wants one number and one winner from the tests of her Claude-based booking assistant. Her contractor grades several qualities and has been pasting a hand-labeled chart into emails.

The optional `summary` object in a Claude API hillclimb `state.json` (hillclimb state schema v2) carries exactly that:

```ts
summary?: {
  best_variant?: string,
  headline_metric?: string,
  test?:  SplitScore,
  val?:   SplitScore,
  train?: SplitScore,
}
```

`best_variant` takes a variant id such as `"v1"`, naming the winning version. `headline_metric` takes a metric id, for example `"slot_correct"`. It states which metric the `test`, `val` and `train` scores were computed over, and it titles the score-by-split chart in `report.html`. Of the three, `test` is the headline score and is shown with confidence interval (CI) bars. The contractor should compute all three split scores over the metric he names.